# Troubleshooting: Claude Code shows `Thinking can't be turned off`

**Symptom.** You press `Option+T` (macOS) or `Alt+T` (Windows and Linux), or open the thinking row in `/config`, and Claude Code displays `Thinking can't be turned off`. A related symptom is that thinking appears to be off, but Claude keeps reasoning before it answers.

**Background.** Extended thinking is the reasoning Claude emits before responding. Some models do not allow it to be disabled: Opus 5.5 and later, Sonnet 5.5 and later, Haiku 5.5, and the Fable models. On these, the effort level is the control for how much thinking happens, so pick a lower level with `/effort`.

**Fix on the Anthropic API.** If thinking must be fully off, move to a model that permits it, such as `claude-opus-5`, `claude-sonnet-5`, or `claude-haiku-4-5`. Set the model by its ID:

```text
/model claude-sonnet-5
```

An alias will not work for this. Aliases such as `sonnet` select models whose thinking cannot be disabled; on the Anthropic API, `sonnet` resolves to Sonnet 5.6. After switching by ID, use the session toggle again.

**Fix on third-party providers.** On providers such as Amazon Bedrock and Microsoft Foundry, turning thinking off is not a guarantee. Models with adaptive reasoning, which makes thinking optional on each step, may still think. Lower the effort level to reduce the amount.

**Check.** Run `/status` to see which model the session is on, and press `Ctrl+O` to toggle verbose mode, where reasoning appears as gray italic text.